**New ID for a previously removed Claude Tag channel**

A new ID is assigned when a removed Claude Tag channel is set up again. That happens on the next mention of Claude, provided the channel inherits Claude being on, for instance from its Slack workspace. The channel returns with no settings of its own and none of the deleted memory. Where the inherited value is off, Claude stays off, as removal leaves the inherited value unchanged. The Claude Tag API is in beta for Claude Enterprise organizations only.